**Remove Slack Channel (Claude Tag, beta Organization API)**

Remove Slack Channel, in Anthropic's beta Organization API, removes a Slack channel from Claude Tag.

```
DELETE /v1/organizations/claude_tag/slack_channels/{id}
```

The deletion happens in two stages. The channel's stored settings and its Bundle Targets are deleted at once. Then, in the background, the channel's sessions and their transcripts, its memory, its routines and the artifacts published from it are deleted. None of it can be restored. The channel in Slack and its messages are unchanged.